**Text that only becomes a command after substitution**

A skill or command need not contain a finished shell command to be flagged. If an argument or a plugin option can turn its text into one, that counts the same as literal shell-command syntax under the frontmatter. Such commands matter because Claude Code can run them ahead of sending the text to Claude, wherever the session runs, including on a member's own computer. For a version that is not `remote`, the Claude Enterprise Plugins API records either case as `reach: privileged`.